Every runner who uses a marathon-coaching app connects an account at a third-party fitness tracker, and the app's agent must read the right person's workouts. The developer has been passing tokens around in ad hoc fashion whenever a session begins.

Vaults in Claude Managed Agents are stores of per-user credentials for third-party services. You register a credential once and reference it by ID when you create a session, so a session for one runner points to that runner's stored access.

The app also calls an OAuth-protected MCP server of race calendars, where the agent acts as itself and on no runner's behalf. Workload authorization grants cover that case: they are short-lived signed grants that let an agent call such a server as itself, with no secret for you to store.